A site reliability engineer notices two oddities. Her gateway, whose clock runs slightly fast, sometimes rejects a token from Claude as expired. Meanwhile a test against a cloud provider shows a token being accepted a little after its stated expiry.

Both relate to the `exp` claim of the identity token that Claude Tag presents through Federated agent access. The claim is set 10 minutes (600 seconds) after `iat`, the issue time. A verifier should allow up to 60 seconds of clock skew when it checks `exp`, so she sets her gateway's tolerance accordingly.

The late acceptance is consistent with how `exp` works. It marks the earliest moment a token may stop working rather than an exact cutoff, because cloud providers apply their own grace. Her test shouldn't expect a rejection at the precise second that `exp` names.